It seemed efficient: the makers of a trip-itinerary planner on the Claude API took their 30 worst-scoring eval cases and used them as the training slice for a hillclimb, the loop of changing a prompt and re-scoring it.

Hand-picking the worst cases guarantees two problems. First, the analyzer, the step that reads results and proposes fixes, only ever sees pathological cases. Its fixes target the tail of odd itineraries and miss the wider population of requests.

Second, selecting on low baseline scores brings regression to the mean. Some cases scored badly through bad luck, so they "improve" on a re-run by chance alone, with no help from the prompt.

The team should discard the hand-picked slice and draw the train/test split at random, stratified by `tags[0]` (each case's first tag). The analyzer can still concentrate on the failures that land in train.